**One member, two groups, two different spend limits**

A person in a usage-based Claude Enterprise organization can be in more than one group, and those groups can have different per-user monthly spend limits. Claude then applies either the higher amount or the lower amount, depending on how the organization has configured it. That choice is made under Spending defaults, with the setting named Multi-group spend limit. It settles conflicts among group limits only, since a limit set on the individual member always takes priority over them.